**Q: SSO token expires mid-turn while my client is streaming events. What happens? Self-hosted Claude Managed Agents 0.20.0, coming from 0.17.0.**

The event stream closes 1 minute after the single sign-on token expires. Releases after 0.17.0 introduced this behavior. The turn itself continues, and your client gets no error, so the close tells you nothing about whether the agent has finished.

Handle it in the client with two steps. First, reconnect with a fresh token. Second, list the session's past events to fill the gap between the close and the new stream. A client that only reconnects is left without the events from that gap.